**`context_management={"edits": [{"type": "compact_20260112"}]}` on the resumed request**

This bare edit is what Anthropic's Python example sends in the request that follows a paused threshold compaction (Claude API, beta). The beta header remains, and `pause_after_compaction` is absent this time. The resulting `response.content` becomes the assistant's final message in the history.

```python
response = client.beta.messages.create(
    betas=["compact-2026-01-12"],
    model="claude-opus-5-6",
    max_tokens=16000,
    messages=messages,
    context_management={"edits": [{"type": "compact_20260112"}]},
)
messages.append({"role": "assistant", "content": response.content})
```